Suppose a Claude app classifies text in one place, summarizes in another, and runs an agent loop elsewhere. The inputs that test the classifier differ from those that test the summarizer, and the way to grade each differs too. Folding all three into a single benchmark is therefore a mistake. The useful opening question is which feature needs a number first, and the answer sets the scope of the evaluation: one flow per eval.